After shutting down the machine that ran his podcast show-notes agent, a developer assumed that the past conversations had vanished along with it. They had not: the old session transcripts still existed.

This is expected on Claude Managed Agents. A session is a stateful resource, and its transcript persists until the developer deletes it. To clear out finished episodes, he has to delete those sessions' transcripts himself.

The same statefulness matters for Zero Data Retention (ZDR). Managed Agents is not eligible for ZDR, with one exception: self-hosted Managed Agents under Legacy ZDR. Running tools on his own hardware without Legacy ZDR does not fall under that exception. The product is in beta, and its beta header is `managed-agents-2026-04-01`.